**Q: I'd love to test how my Claude Code plugin handles a follow-up message halfway through a chat, not just an opening prompt. Is that possible? And will I still get the with/without comparison?**

Yes to the first. Save the earlier transcript as a `.jsonl` file and name it in `context.history_file` in the case's `case.yaml`. The case's prompt is then used as the next user turn.

```yaml
schema_version: "1.1"
name: follow-up-turn
context:
  history_file: transcript.jsonl
```

The comparison needs a flag in one situation. When the target you give `claude plugin eval` is a path such as `.`, this kind of case skips the no-plugin baseline arm by default, on the assumption that the recorded conversation already reflects the plugin. You'll see a `single-arm (no Δ)` notice on stderr. Pass `--ablation with-without` to run both arms.